Some time ago, a developer at a meal kit service ran a file that created IAM roles in AWS with names like `anthropic-efs-ingest`. He is now back in the Claude Console, working on the bucket connection, and wants to know where his situation is covered.

The roles came from an earlier setup file for customer-owned storage, the Enterprise Frontier Safeguards (EFS, in beta) option that keeps Sealed Safety Data in your own Amazon S3 bucket. That file used fixed role names, while the file from the **Connect storage** dialog creates seven roles. Anyone who already ran the earlier one should open Troubleshooting for customer-owned storage and read the entry "Test setup says that Anthropic could not assume the verify role".

One exception applies: a fixed-name setup that already passed **Test setup** should stay as it is, together with its storage destination.